**What Claude Tag's sensitive-content check looks for**

The sensitive-content check runs before Claude Tag posts a result from a member's personal connectors (their own claude.ai connectors) directly to a Slack channel. Flagged results are held for the member's review. It looks for content such as:

* Credentials and secret keys
* Personal identifiers
* Compensation, HR and performance records
* Personnel changes, including layoffs, offboarding, hiring and candidates
* Customer, deal and other commercial information
* Privileged legal material
* Company strategy, unannounced plans and in-flight projects
* Protected-class information
* Medical and health information
* Security incidents

The check is a screen, not a guarantee.